Someone at a terminal who wants a task to run remotely can pass a description to the Claude Code CLI with `--cloud`:

```bash
claude --cloud "Fix the authentication bug in src/auth/login.ts"
```

Someone on a phone opens the **Code** tab in the Claude mobile app. In the Desktop app, the route is the environment selector, where the user chooses an environment listed under **Cloud**. In a browser, the address is claude.ai/code, which is called Claude Code on the web. Each of these routes starts a Claude Code cloud session.